Lists of pixel coordinates tell Hannah, a museum registrar, very little about whether her answers will land in the right spots on a flat loan form. She wants to see the positions drawn on the page.

The PDF skill in the research-agent demo of Anthropic's `claude-agent-sdk-demos` repository has a script for this. Its FORMS.md says to create a validation image for each page, running the command from the directory that contains FORMS.md:

```
python scripts/create_validation_image.py <page_number> <path_to_fields.json> <input_image_path> <output_image_path>
```

The arguments are the page number, the `fields.json` file holding the field coordinates, the PNG image of that page and the path for the new image. Red rectangles in the result mark where text should be entered, and blue rectangles cover label text. For a three-page form, Hannah runs the command three times.